Editors using a newsroom headline tool on Claude Opus 5.6 can press "Try again," which deletes Claude's last reply and adds a fresh user message. Requests built that way return a 400 error whenever a one-turn style note preceded the deleted reply. The developer assumed an expired note no longer counted.

It does count. The note is a turn-scoped system message (`clear_at: "next_user_message"`, beta header `mid-conversation-system-clear-at-2026-08-21`). A later user message clears it so that it renders nothing, yet the Messages API still applies the placement rules for system messages that carry content. A `user` message directly after it is rejected; an `assistant` turn has to come between them.

Keep the rejected reply in the array and put the retry request after it:

```json
[
  { "role": "user", "content": "Headline for the flood story." },
  { "role": "system", "clear_at": "next_user_message", "content": "Eight words maximum." },
  { "role": "assistant", "content": "River Tops Banks Overnight" },
  { "role": "user", "content": "Try again." }
]
```